To look up a version or a digest for a Claude Enterprise MCP tunnel deployment, an operator turns to the Releases listing, where Anthropic records both. Someone who plans an upgrade can find those identifiers there and then follow the Migration guidance, which explains how to upgrade a release or leave research preview.